**A new hire who never saw the welcome questions**

On his first day at a logistics firm, Tomasz opens Claude Desktop and lands directly in the app. A friend at another company had described being asked about her job and then walked through adding plugins and connectors, so he wonders whether his install is broken.

It is working as configured. His employer runs Claude Desktop on 3P, the third-party deployment, and has turned on the managed-configuration key `disableFeatureDiscovery` (boolean, default false, since version 1.21459.0). The key hides feature announcements. In Claude Desktop it also skips the first-start question about a new user's role, along with the guided setup of plugins and connectors that follows that question.

The guided setup is still available on request. Tomasz can start it himself by entering:

```
/setup-claude
```